**Worked Example: Carrying a Launch Decision Across Assistants with Jetpost**

Suppose that a project lead plans a launch in Claude and has added Jetpost, the shared-inbox plugin from the Claude marketplace. The three prompts below are examples from Jetpost's listing.

At the end of the planning session, the lead types, "Save what we decided today so I can pick it up in ChatGPT." The relevant feature is what Jetpost calls shared AI memory: one place for decisions, plans and research that any AI assistant can read. The benefit that the listing claims is that the lead no longer has to explain the project again in each new chat.

ChatGPT is one of several possible destinations. Jetpost's listing says that it syncs memory and context across Claude, ChatGPT, Grok, OpenClaw, Hermes, Muse, Devin, Gemini, Cursor and other AI tools a person uses.

Next, the lead wants feedback from colleagues and writes, "Send this plan to my team on Jetpost." Teammates then work in the same note, where they can reply, comment and edit.

On returning to Claude, the lead asks, "What did my team say about the launch note?" Claude can read the replies and resume from the point where the thread stopped.

Later, the lead may need to recall an earlier choice. Jetpost's search finds past notes, decisions and conversations across the workspace.